Tomás writes desktop agent software. He has two wishes: to get a standards group to cover how his app lays out remote content on the local disk, and to join that group formally.

The group is the Model Context Protocol (MCP) Filesystems Working Group, which aligns MCP Resources with filesystem semantics, and his two wishes go to different people. Host-side sandbox and local-disk semantics are listed as out of scope, so taking them on would be a scope expansion. That requires Core Maintainer approval; neither the Leads nor group consensus is the listed authority for it.

Membership follows a separate route. Approval of a new WG Member rests with WG Member sponsors, so Tomás needs sponsorship from WG Members to join at that level.